**Q: I watch our token spend closely. The Claude Code Migration Kit wants two skeptic reviewers on every batch of gap inventory rows. Doesn't that double the cost, and is there any evidence that it pays off?**

It does double it, and the kit's gap inventory prompt says so directly: "Two reviewers per batch double the spend." The evidence that the prompt offers comes from Run 1, recorded in RUN-NOTES. In that run, the skeptic round, in which independent reviewers attack the proposed inventory entries, found seven evidence defects in twenty rows that were otherwise confirmed. The figure is the kit's own report from that one run.